`authorization_check_inconclusive`, `authorization_check_unavailable`, `cmek_key_unreachable` and `storage_not_ready` are four error codes that the Claude API's beta Messages endpoint, `POST /v1/messages`, returns with HTTP status 503. Each one is a value of `error.details.error_code` in the response body. With streaming, the 503 applies to a request that the API rejects before the stream opens. An error that comes later is delivered inside the stream and carries no status, since the response is already 200.